An engineer's agent streams responses from Claude Fable 5 and saves every content block into the conversation history. One day a safety classifier cuts a response off partway, Opus 4.8 takes over, and two errors follow: her JSON parser chokes on half a tool call, and the next request to the Claude API fails.

Both come from keeping the leftovers of the interrupted output. After a mid-stream classifier block, meaning one that arrives once output tokens have started streaming, omit any `thinking`, `tool_use` or other blocks that appear before the fallback. A truncated `tool_use` block is unparseable JSON, which explains the parser error. Thinking blocks from another model will break the next call, which explains the failed request.

If she wants the logic in her client without writing it by hand, the refusal-fallback middleware in the Anthropic SDKs (Python, TypeScript, Go, Java, C#) manages the `fallback` content blocks in conversation history.